# Design note: how Claude Code's bare mode limits a running session

The `--bare` flag is best known for trimming Claude Code's startup, but it also restricts what happens after the session begins. Automation built on `claude --bare -p` should account for three limits.

**MCP servers.** A server connects only if it was supplied on the command line, with `--mcp-config` for instance. An interactive bare session additionally skips the automatic IDE connection, and passing `--ide` restores it.

**System reminders.** These are the notes that Claude Code would normally add alongside prompts and tool results. Bare mode omits them, so Claude receives only the prompts and results. Two consequences follow as examples: Claude isn't told when a file it edited earlier changes on disk, and it isn't given the list of available skills, even skills from a folder named with `--add-dir`.

**Background tasks.** Claude can't start background commands or background subagents. The other features that the `CLAUDE_CODE_DISABLE_BACKGROUND_TASKS` variable disables are off as well. When a command hits its timeout, it stops instead of moving to the background, so a job shouldn't count on long commands carrying on behind the conversation.

**Version boundary.** All three limits were only partly enforced before Claude Code v2.1.286. In those earlier versions, an interactive `--bare` session connected the same MCP servers as a normal session, system reminders were sent in every `--bare` session, and background tasks remained available.